**Q: I'm new to setting up cloud access for Claude Tag. If I only allow the `storage.googleapis.com` host, that keeps Claude inside our own company's storage, doesn't it?**

No. In Claude Tag's federated agent access, a host such as `storage.googleapis.com` or `s3.us-east-1.amazonaws.com` is shared: it serves every customer of that cloud. The allowed hosts on a connection therefore limit which services Claude calls, not which accounts or projects it reaches. Limiting reach mostly happens on the cloud side. For an AWS role, name your own resources in the permissions policy or add an `aws:ResourceOrgID` condition. For a Google Cloud identity, bind a Principal Access Boundary policy, which limits reach for the permissions Google lists.